**Two checks for a sandboxed command that can't connect**

A shell command in Claude Code's Bash sandbox that fails to reach a website or server (a host) calls for two checks. First, confirm that the host has been allowed, for example in the `sandbox.network.allowedDomains` list. Second, look at the program behind the command and find out whether it sends its traffic through the sandbox network proxy, because a program that skips the proxy can fail even when the host is allowed.